**Per-customer onboarding in Enterprise Frontier Safeguards on Amazon Bedrock**

Per-customer onboarding is the procedure that a platform, meaning a company serving Claude to its own customers through Amazon Bedrock, repeats for every end customer who uses Enterprise Frontier Safeguards (EFS). It begins only once that end customer's S3 bucket and KMS key have been chosen or set up. Three groups count as other kinds of end customer: those who already have a user profile, those who buy API access from the platform, and those who serve Claude to customers of their own. Separate guidance covers these groups, and the platform reads it before the standard steps.